**Q: One-hour tokens sound easier to cut off than 28-hour ones. Should I turn off `continuousAccessEvaluation` on our Claude Desktop local Microsoft 365 connector to get faster revocation?**

Turning it off doesn't give you that. When the field is `disabled` on the connector's entry in Claude Desktop on 3P, the connector keeps standard one-hour Microsoft Graph tokens. If you revoke a user's sessions in Entra, the revocation takes effect only when the current one-hour access token runs out.

The default, `enabled`, requests Continuous Access Evaluation-capable tokens. Those last up to about 28 hours but stop working within minutes of a revocation. The field needs Claude Desktop 1.49585.0 or later, and earlier versions use one-hour tokens whichever value you set.